**When Claude requests an action that your code doesn't cover**

Imagine a Python integration that implements screenshots, left clicks and typing, and then receives a `scroll` call. The request should raise an error naming the missing member, meaning the individual toolset action. A `match` on the name with a `raise` placed after it does this:

```python
def type_text(text):
    return f"typed: {text}"


def handle_computer_action(name, tool_input):
    match name:
        case "screenshot":
            return capture_screenshot()  # your own helper
        case "left_click":
            return click(tool_input.get("coordinate"))  # your own helper
        case "type":
            return type_text(tool_input["text"])
    raise ValueError(f"Unknown or unimplemented member: {name}")
```

This name-based dispatcher is the action handler of the computer use tool (`computer_toolset_20260801`) on Claude Platform.